**I paused a scheduled deployment yesterday; the backup is older. Still paused after restoring?**

*Self-hosted Claude Managed Agents, backup taken on 0.20.0.*

Not unless you pause it again. Scheduled deployments follow the schedules stored in the backup, regardless of later pauses, edits, or archiving. For backups from 0.20.0 or later, pause them all before the server starts. On Kubernetes, connect to `<database>` as `<role>`:

```sql
UPDATE deployments SET paused = TRUE, next_run_at = NULL
  WHERE archived_at IS NULL AND NOT paused RETURNING id;
```

On Docker Compose, from the old Compose directory:

```bash
docker compose exec -T postgres sh -c 'psql -U "$POSTGRES_USER" -d "$POSTGRES_DB" \
    -c "UPDATE deployments SET paused = TRUE, next_run_at = NULL WHERE archived_at IS NULL AND NOT paused RETURNING id"'
```

Keep the output. It's your list of the deployment IDs that this statement paused.